Carlos volunteers as the tech person for a nonprofit food bank on a Claude Team plan. He has gone through the Microsoft login setup for Claude twice, the test sign-in still doesn't work, and he is about to send a message that says only "it's broken."

Claude's Support team handles issues with Microsoft Entra ID single sign-on (SSO), and a request should include two items: the Entra tenant ID and a screenshot of the SAML configuration. Carlos finds that configuration in the Claude application in the Entra Admin Center, under **Single sign-on → SAML**, captures it, and attaches it along with the tenant ID.

Support is not the place to request the Entity ID or Reply URL (ACS URL). Those values come from the WorkOS setup flow, which his plan reaches at claude.ai/admin-settings/identity.